# Troubleshooting: `AADSTS9010010` when connecting a managed MCP server

**Applies to:** Claude Desktop on 3P, remote (`http` or `sse`) entries in `managedMcpServers` that use Bring your own client OAuth with Microsoft Entra ID.

**Symptom.** Sign-in to the MCP server fails, and Entra ID reports `AADSTS9010010`.

**Cause.** During sign-in the app sends an OAuth parameter named `resource`, and by default its value is the URL that the MCP server publishes. The parameter binds the token to that one server. Entra ID refuses it when the URL is not an Application ID URI in your tenant.

**Fix.** Set the boolean `oauth.omitResource` to `true`, which stops the app from sending `resource`. Use it only when the identity provider rejects the parameter.

```json
{
  "name": "example-server",
  "transport": "http",
  "url": "https://mcp.example.com/mcp",
  "oauth": {
    "mode": "byo",
    "clientId": "<client-id>",
    "tenantId": "<tenant-id>",
    "scope": "api://<app-id>/<scope>",
    "omitResource": true
  }
}
```

**If the entry then is not loaded.** `omitResource` has three prerequisites, and the app does not load an entry that misses any of them:

- `clientId` is set.
- `scope` contains an API scope. Without `omitResource`, `tenantId` or `autoConnect`, an unset `scope` makes the app request whatever the server advertises, but any of those three makes this space-separated string mandatory.
- Exactly one sign-in server is named, through `tenantId`, a single `authorizationServer`, or `authorizationUrl` with `tokenUrl`.

**Check before rollout.** With `resource` gone, `scope` is the only thing that says which API the token is for. Confirm that it names this server's app. A scope that belongs to a different app is accepted, and the MCP server then receives a token that was meant for that other app.